**When the weekly digest should read more than one channel**

A team may find that part of its week happens in another channel, or that the status should reflect the pull requests merged that week. Either one can be brought into an existing digest with a follow-up message after the initial setup. Claude Tag, which is Claude working in a team's channel as @Claude, accepts such additional sources for its weekly digest routine, the scheduled task that posts the status draft.